**Which deployment options can build-mcp-server recommend?**

Five. The `build-mcp-server` skill, part of the MCP Server Dev plugin for Claude, recommends a deployment model in the second phase of its workflow, after it has examined your use case. The candidates are remote HTTP, elicitation, MCP app, MCPB, and local stdio. Two of them have a dedicated companion skill in the same plugin. An MCP app is an MCP (Model Context Protocol) server with embedded UI widgets, and `build-mcp-app` adds those widgets. MCPB is a bundle format for local machine access, and `build-mcpb` handles that packaging.